A valuation reviewer notices that about 80% of a company's estimated worth comes from the years after the forecast ends. She wants to know whether that share is a warning sign.

By the standard in Task 3 (Valuation Analysis) of the initiating-coverage skill, in Anthropic's anthropics/financial-services repository, it is. Terminal value is the part of a discounted cash flow valuation that stands for everything beyond the projected years. The skill's terminal value sanity check asks whether that amount is below 60-70% of total enterprise value. To run it, the reviewer divides terminal value's contribution by total enterprise value and compares the result with that threshold. If the share exceeds 70%, the workflow says the projections may not be long enough. At 80%, the length of her forecast period is the thing to question.